Your environment points to the setup path for a new Claude Enterprise MCP tunnel. For deployment on a Linux host, there is Docker Compose. Teams that work with Argo CD, Kustomize, `kubectl apply`, or Helm itself follow the Helm setup instead, keeping in mind that Kustomize and `kubectl apply` call for a server certificate that the team issues.